**Q: Do I need to enable the injection classifiers for computer use? And if they don't suit our fully automated setup, who do I talk to?**

Nothing needs enabling. Whenever you use Claude's computer use tool, classifiers automatically scan what it returns, such as screenshots, for prompt injection: instructions in content that didn't come from you. A flag steers the model to check the instruction's origin before acting.

That protection isn't ideal for every use case, and a setup with no human in the loop is an example. To opt out and turn it off, contact support at https://support.claude.com/en/. Precautions such as a minimal-privilege VM or container and a domain allowlist matter even while the classifiers are on, so keep them in place.